**Q: I manage a Claude Tag Slack channel with Anthropic's Terraform provider. Can I write values into the `sources` attribute in my configuration?**

No. In the `anthropic_beta_claude_tag_slack_channel` resource, which represents a Slack channel set up for Claude Tag, the attributes listed under `sources` are read-only. The `sources` attribute is split into nested schemas, one per setting, including `sources.instructions`, `sources.model`, `sources.reply_mode` and `sources.guest_policy`. You can read what these schemas contain, but you cannot assign to them. Values that you want the channel to keep, such as its `instructions` or `model`, belong in the resource's `settings` attribute instead. The Anthropic Terraform provider is in public beta, and Anthropic warns that breaking changes may require updates to your configuration.